Cleaning up after an agent run involves two distinct deletions in Claude Managed Agents, Anthropic's beta agent harness: one for the session and another for any files the developer uploaded. Both are done through the API and are available at any time. Until the developer takes that step, a session's transcript remains stored, since sessions are stateful resources.